**Q: Could you walk me through an example? I can't picture how grouping by project, by tag, or both changes a report.**

The Usage and Cost Analytics API's beta reports for Claude Enterprise allow all three groupings. Take one month grouped by both claude.ai project and the `cost_code` project tag (names shown here instead of project IDs):

| Project | `cost_code` | Cost (USD) |
| --- | --- | --- |
| Market analysis | `CC-4410` | $864 |
| `null` | `null` | $500 |
| Contract review | `CC-4410` | $300 |
| Office move | `null` | $150 |

`null` means no project or no tag value: $500 was outside any project, and Office move had no code. Group only by `cost_code` and the month collapses to two rows, $1,164 for `CC-4410` and $650 for `null`.